**Q: How does the customer page load the Cobrowse SDK in the Zoom plugin's form assistant example? Which URL?**

In the Form Completion Assistant quick start of the partner-built Zoom plugin (Anthropic's knowledge-work-plugins repository), a loader snippet in the page's head defines the global `ZoomCobrowseSDK` and inserts a script with `async` set to false. The URL contains `ZOOM_SDK_KEY`, your app's SDK key, and ends in `js/2.13.2`.

```javascript
const ZOOM_SDK_KEY = 'YOUR_SDK_KEY';

(function(r, a, b, f, c, d) {
  r[f] = r[f] || { init: function() { r.ZoomCobrowseSDKInitArgs = arguments }};
  var fragment = a.createDocumentFragment();
  function loadJs(url) {
    c = a.createElement(b);
    d = a.getElementsByTagName(b)[0];
    c["async"] = false;
    c.src = url;
    fragment.appendChild(c);
  }
  loadJs(`https://us01-zcb.zoom.us/static/resource/sdk/${ZOOM_SDK_KEY}/js/2.13.2`);
  d.parentNode.insertBefore(fragment, d);
})(window, document, "script", "ZoomCobrowseSDK");
```

The guide places this code inside a `<script type="module">` tag.